**Q: Which technical indicators does CoinMarketCap MCP support?**

The Claude marketplace listing for the CoinMarketCap plugin names four: moving averages, MACD, RSI and Fibonacci levels. CoinMarketCap MCP is the name that the listing gives the integration, and technical analysis is one of the capabilities it describes. Two entries in the plugin's tool list have technical analysis in their names, `get_crypto_technical_analysis` and `get_crypto_marketcap_technical_analysis`. The same plugin also offers real-time price quotes, global market metrics, on-chain metrics and derivatives data.